The Solo path is the branch that the litigation-legal plugin's cold-start-interview skill (GitHub repository anthropics/claude-for-legal) runs when the user's role is `solo`. Its Sections S1–S3 cover caseload, client expectations, contingency or retainer economics and office management. Afterward the skill runs the Firm-associate path, Parts A–D, because solo practitioners still write briefs and work cases. Claude is told not to run the In-house path for these users: reserves, ASC 450, board memos and settlement-authority ladders up to a GC (general counsel) are the wrong frame for a solo practice.